When a Java class calls `client.beta().environments().create(...)` to set up a Claude Managed Agents (beta) cloud environment with limited networking, it needs a type for the request, a type for the cloud config and a type for the network settings. The Anthropic Java SDK provides them under these fully qualified names:

```java
import com.anthropic.models.beta.environments.EnvironmentCreateParams;
import com.anthropic.models.beta.environments.BetaCloudConfigParams;
import com.anthropic.models.beta.environments.BetaLimitedNetworkParams;
```

All three sit in the package `com.anthropic.models.beta.environments`.